**What happens to a workspace that was left out of the key policy**

Three Claude workspaces share one AWS KMS customer-managed encryption key (CMEK), and an administrator restricts the key but enters compartment IDs for only two of them. The third workspace is now unable to use the key, because an unlisted workspace is shut out. The rule for the workspace condition in the key policy follows from this: name each workspace that uses the key, with none omitted.